**Should `cache_control` stay once resending stops?**

Yes. A developer who no longer resends history on each turn may expect prompt caching to be redundant, but the model reads the full conversation regardless and the bill stays the same. What improves is how soon the first token arrives. This is the behavior of message threads, a beta feature, and each request in one should carry `cache_control`. Most context editing and on-demand compaction are unavailable in threads; one form of threshold compaction is accepted on the Claude API, Claude Platform on AWS and Claude in Microsoft Foundry.